If a smaller model paired with a stronger one shows almost no improvement, check whether it ever asked for help. That explanation held on GPQA Diamond on October 7, 2026, when Claude Opus 5.5 was available to advise Claude Haiku 5.5 and Claude Sonnet 5.5, yet was consulted on none of the 198 questions. Scores moved by only 0.5 points for Haiku 5.5 and 1.0 points for Sonnet 5.5, both inside the noise between runs. No prompt had asked these executor models to consult, and they left the Claude Platform advisor tool unused.